**All our Claude traffic goes through Google Cloud. Is Anthropic's Rust crate any use to us, or were cloud customers left for later?**

Cloud customers were included from the start. The Rust SDK launched in public beta on December 16, 2026, and besides the Claude API it worked with these platforms:

- Claude Models on Google Cloud, both Anthropic managed and Google managed
- Amazon Bedrock
- Claude Platform on AWS
- Microsoft Foundry

Both Google Cloud offerings are on that list, so it doesn't matter which one your team uses. You install the SDK with `cargo add anthropic`. Plan for its beta status: until version 1.0, minor releases could include breaking changes.